**For EKS, I figured the Claude API federation rule should match my pod's IAM role ARN, with `sts.amazonaws.com` as the audience. Correct?**

Neither value fits the EKS projected-token path of Workload Identity Federation (WIF). A projected Kubernetes token has a `sub` claim shaped like `system:serviceaccount:<namespace>:<service-account-name>`, and `subject_prefix` is compared with that claim. The audience to match is Anthropic's:

```json
"match": {
  "subject_prefix": "system:serviceaccount:inference:inference-worker",
  "audience": "https://api.anthropic.com"
}
```

Satisfying the second check takes a dedicated service-account token projected with `audience: https://api.anthropic.com`. Don't reuse the default token from IAM roles for service accounts (IRSA). It carries `aud: sts.amazonaws.com` and exists for AWS role assumption.